**Are custom roles just feature on/off switches, or can I also control which models and integrations people get?**

They cover more than features. On Claude Enterprise plans, a custom role governs three areas in addition to capabilities such as chat or Claude Code, and each has its own tab in the role editor:

- **Permissions** holds admin permissions, which open administrative areas like billing, identity, or privacy to members without making them Owners.
- **Connectors** controls the connectors your organization has added, such as Slack or Google Drive.
- **Models** controls model access.

Owners, Primary Owners, and custom roles with Identity & Access set to "Can manage" edit these in Organization settings > Roles.